To remember whose tool logins are whose, a fitness-coaching platform planned to squeeze each trainer's account number into a label string. Claude Managed Agents (beta) has a separate field for that number. A vault, the object that stores credentials for the MCP tool servers an agent calls, is created in the Anthropic PHP SDK with a readable `displayName` and a `metadata` array, and `metadata` can record the platform's own end-user ID.

```php
$vault = $client->beta->vaults->create(
    displayName: 'Alice',
    metadata: ['external_user_id' => 'usr_abc123'],
);
echo $vault->id . "\n"; // "vlt_01ABC..."
```

The label stays a plain name, and the trainer's ID sits under its own key. The returned `$vault->id` begins with `vlt_`. That is the value the platform passes when it adds credentials to the vault or attaches the vault to a session.